A team building an LLM application may need to add tracing and observability, move hardcoded prompts into a managed prompt system, or query its traces and datasets from a CLI. It may also want CI/CD experiment gates that check for regressions automatically, or a way to look up documentation, SDK usage and integration guides. When the platform in question is Langfuse, the open-source LLM engineering platform, all five of these tasks have matching skills in the Langfuse plugin for Claude Code.